# How to keep approval prompts for the local Microsoft 365 connector before Claude Desktop updates

Claude Desktop 20.12914.0 and later let users approve most write tools of the local Microsoft 365 connector for more than one call. Once a user has done so, content that Claude reads, such as an email, can steer Claude into calling the tool again unasked, including tools that delete mail and files, create mail filters, or make sharing links. The approval survives a disconnect and a sign-in with a different account. Make these changes before devices update.

**1. Require a prompt on every call.** In the connector's `managedMcpServers` entry, set the tool to `"ask"` in `toolPolicy`, the per-tool approval map. This holds in every mode.

```json
{
  "toolPolicy": {
    "sharepoint_delete_item": "ask",
    "outlook_create_filter": "ask",
    "outlook_send_mail": "ask"
  }
}
```

**2. Or cap approvals at one task or Code session.** Set `mcpWriteToolsAlwaysAllowEnabled` or `mcpPersistentAlwaysAllowEnabled` to `false`. Claude Desktop then disregards any **Always allow** that a user gave earlier in a Code session. These keys add no prompt in Auto mode or in bypass permissions mode, so use step 1 for tools that need one there.

**3. Watch the timing.** When `mcpWriteToolsAlwaysAllowEnabled` is the only key you set, and you set it after the update, scheduled tasks in the Claude tab go on using every **Allow for all tasks** that users have already granted.

**4. Look for old `allow` values on send tools.** Send tools, such as `outlook_send_mail`, follow their own `allow` rules in Claude Desktop 18.57950.1 or later, and an `allow` written earlier takes effect when a device updates. Change the tool to `"ask"` first if each call should still be approved.